**What happens if my MCP server sends a pre-filled value to a client that has never heard of that feature?**

The client ignores it. Under SEP-1034, the Model Context Protocol proposal created on 2025-07-22, clients that don't understand the `default` field in an elicitation schema (the description of the form fields a tool asks the user to complete) disregard that field. The wording sets two levels: clients that support defaults SHOULD pre-populate form fields, and clients that don't support them MAY ignore the field entirely. Client authors can therefore adopt default support at their own pace. For your server, this means a value you suggested may never be shown as pre-filled on some clients. The current MCP specification, not the finalized SEP, has the authoritative requirements.